**Why a "step 2 of 3" counter can break**

A counter that advances by one for each stage of a Claude Managed Agents (beta) workflow run, an execution of an agent-written program, relies on behavior the API doesn't promise. Stages do run singly, once at most, in declared order, yet your code must accept overlap between open stages, an event for an undeclared stage, and a completed run in which a declared stage never began. The declared stages are the `phases` of `workflow_run.created`.